**Now that we send `fallbacks`, can the retry wrapper around our Claude API calls go?**

*It catches rate limit and overload errors. It feels redundant.*

Keep it. Server-side fallback, the beta feature (header `server-side-fallback-2026-07-01`) in which the API retries a refused request on another model, reacts to one event: a refusal from a safety classifier. Rate limit errors and overload errors are outside its job. When a request that carries `fallbacks` comes back with either error, no fallback was triggered by that error, and your code has to retry the request. The wrapper and the `fallbacks` field therefore cover different failures: the field handles classifier refusals, and the wrapper handles rate limiting and overload.